Nadia maintains error handling for a fintech team's admin scripts. One call, meant to take a bot out of a workspace, failed with status 403, and her handler printed only the number.

The response body carries more detail. Besides the general HTTP errors that any Claude API method can return, the Delete Service Account Workspace Member endpoint (`DELETE /v1/organizations/workspaces/{workspace_id}/service_accounts/{service_account_id}`) can return the error code `sandbox_egress_restricted` with HTTP status 403. That code appears as the value of `error.details.error_code` in the response body.

Nadia should have her handler parse the body, read `error.details.error_code`, and log it next to the status. She can then see whether a 403 was `sandbox_egress_restricted`. The handler should also expect a 400, which this endpoint returns for archived workspaces.